Jamal pushes new settings to a test laptop at a pharmacy group, switches to the Claude Desktop window that has been open all morning, and sees that extensions still work. He starts rewriting the profile, convinced that he made a typo.

The profile may be fine. A Claude Desktop policy is the set of settings that a device management tool installs on a macOS or Windows computer, and Claude Desktop applies its keys when the app starts. This holds for the four keys in Anthropic's sample for Cowork (local mode) under the Claude Enterprise HIPAA configuration: `forceLoginOrgUUID`, `isLocalDevMcpEnabled`, `isDesktopExtensionEnabled` and `otlpContentCapture`. Before running any check, Jamal needs to quit Claude Desktop on the managed computer and open it again. Only then do the checks tell him whether the policy loaded.